The Endpoint Detection and Response (EDR) integration for Cowork lets admins run their organization's EDR sensor inside the Cowork virtual machine. When Cowork and unified Claude work locally, they run shell commands and code in that isolated virtual machine on the user's computer. The sensor reports activity there to the same console the security team already monitors. The integration covers the virtual machine on the user's computer, not Cowork sessions in the cloud.